**Q: Total beginner here. There seem to be several Claude products. Where do most people start if they just want to talk things through and write stuff?**

Start with Claude.ai. Together with its associated mobile and desktop apps, it is the primary way most people interact with Claude, Anthropic's AI assistant. There you can ask questions, brainstorm ideas, and create and edit documents. Claude.ai is ideal for conversations, writing assistance, research, analysis and creating files, so both of your goals fit. Other interfaces, such as Claude Code or Claude for Microsoft 365, offer the same intelligence but are suited to different types of tasks.